The `has_error` parameter of `client.beta.deployment_runs.list` (Python SDK, Claude Managed Agents beta) filters a scheduled deployment's trigger records, called deployment runs, down to those with errors. Each returned run offers `created_at`, `error.type` and `error.message`. Here `deployment` is the scheduled deployment object:

```python
for run in client.beta.deployment_runs.list(
    deployment_id=deployment.id,
    has_error=True,
):
    print(run.created_at, run.error.type, run.error.message)
```

Leaving the parameter out lists every run, and the expression `run.session_id or run.error.type` then shows each outcome.